Adding more stock market, corporate event or macro data to an AI workflow does not have to involve editing client code. With one financial data listing in the Claude marketplace, a single connection over standard MCP (Model Context Protocol) protocols is enough, and later subscription expansions are made in the vendor's console. viaNexus describes this as a zero-redeploy dataset upgrade, a feature of viaNexus vAST.